Finding the new session ID after `/clear` in the Python Agent SDK means reading `session_id` from the `ResultMessage` that ends the `/clear` turn. The reset notification itself doesn't supply it: its `session_id` points at the old, reset session, and its `new_conversation_id` is a different, opaque identifier for the fresh conversation. That notification is `ConversationResetMessage`, available in Python Agent SDK 0.2.137 or later. This fragment handles messages from the `/clear` turn:

```python
if isinstance(message, ConversationResetMessage):
    old_session_id = message.session_id
elif isinstance(message, ResultMessage):
    new_session_id = message.session_id
```